**Which reminder form to pick, with or without the beta**

Reminders on the Claude API must only ever be appended if earlier `thinking` blocks are to keep passing the preserved thinking check, so old copies are never deleted. An app without the beta adds a text block following the `tool_result` blocks and leaves it there. Claude Sonnet 5.5 should not receive a reminder of either kind after every tool result. With the beta, the form is a turn-scoped system message placed after the tool results and marked `clear_at: "next_user_message"`.